**It's my own custom tool, so any call to it can be async, right?**

Not every call. On the Claude API, being a custom tool is necessary for async handling (a first result with `status: "running"`, then the output later), but three situations still rule a call out. First, a call made by Claude's code through programmatic tool calling can't be async. Second, the request has to still define the tool, so keep its definition in every later request of the conversation, even once the call has ended, or the request returns a 400 error. Third, a call whose result has `tool_reference` blocks can't be async. Send those blocks in a single final result, as the call's first result, after the tool finishes.